The Platform tag of the Zoom Commerce API covers files tied to quotes and deal registrations, per the Commerce reference in the partner-built Zoom plugin (anthropics/knowledge-work-plugins).

```
POST /commerce/file
GET /commerce/files/{associatedReferenceId}/details
GET /commerce/files/{documentReferenceId}
```

The first, `uploadFile`, uploads a PDF attachment in the context of a deal registration or quote. The second, `allFileDetails`, gets details of all associated files. The third downloads an associated file.